Have reviewers ready and bucket monitoring in place for a workspace on the beta Enterprise Frontier Safeguards (EFS) with Claude Models on Google Cloud (Anthropic managed). Safety Cases become your team's job to review, with a 7-day response period that runs from when Anthropic sends one. The handover follows from saving or creating the workspace with your bucket; after the change takes effect, new prompts and responses aren't reviewed by the small, specialized Anthropic team. The setting that the Claude Console switches off, and that is always off with EFS, is Anthropic Human Review.